Restoration returns a Deprecated feature of the Model Context Protocol (MCP) specification to the Active state. It requires a Specification Enhancement Proposal (SEP) that supersedes the deprecation SEP and documents the changed circumstances, and it goes through the same approval path as deprecation. Should the feature be deprecated again later, its minimum deprecation window is measured afresh from the revision in which the new deprecation takes effect.